**What exactly is a "federation profile"? A Terraform resource?** People on my team keep saying our job needs one for the Anthropic provider.

It's a file, not a resource. A federation profile tells the Anthropic Terraform provider how a pipeline authenticates to the Claude API through Workload Identity Federation. It names four things: the federation rule, the service account, the organization, and the token file, meaning the file where your job saved the workload's identity token. If the rule covers more than one workspace or all of them, the profile's `workspace_id` setting also names the workspace to use.

Save the file as `configs/<name>.json` inside the configuration directory, then set `ANTHROPIC_PROFILE` to `<name>`. A file at `configs/deploy.json`, for instance, is selected with:

```sh
export ANTHROPIC_PROFILE=deploy
```